What can Claude reach in a marketing measurement workspace, and how is that access ended? For one connector in the Claude marketplace, the reach is set by the workspace membership and permissions of the user's account, authentication uses OAuth, and revoking the connection is done in the platform itself. The connector is Lifesight's, so the account is a Lifesight account and revocation happens in Lifesight.